**Must every argument be listed in `required`?**

My understanding was that each property in a Claude API tool schema has to go in the `required` list. But my Python function, `get_current_datetime(date_format="%Y-%m-%d %H:%M:%S")`, has a default for its only argument.

**Answer:** An argument with a default value can stay out of `required`. Give its property a `"default"` key instead. Since `date_format` is your function's only argument, the list ends up empty:

```python
"input_schema": {
    "type": "object",
    "properties": {
        "date_format": {
            "type": "string",
            "description": "A string specifying the format of the returned datetime. Uses Python's strftime format codes.",
            "default": "%Y-%m-%d %H:%M:%S"
        }
    },
    "required": []
}
```

The `"default"` value here matches the default in the function's signature.